The MongoDB Atlas plugin for Claude lists four data tools whose names refer to aggregation, indexes and schemas:

```
aggregate
aggregate-db
collection-indexes
collection-schema
```

Its tool list in the Claude marketplace also contains two further Atlas tools, `atlas-list-alerts` and `atlas-load-sample-dataset`. The plugin's description says that users can run aggregations and inspect schemas and indexes through natural language on any MongoDB cluster or Atlas project.